Sometimes Claude returns a paper's title, authors, abstract and a link rather than its complete text. That happens when the paper is not in PubMed Central (PMC), and even the metadata is supplied only if it is available. The gap comes from coverage, since roughly 8 million full-text articles are in PMC against more than 36 million citations in PubMed. Full-text access limited to PMC articles is a condition of using the PubMed connector in Claude.